Before handing a project to a new owner, a developer at a veterinary clinic software company wants to confirm that Claude can no longer touch any code from the team's Slack channel. She reads the team's Claude Tag Bundle, the object that gives Claude GitHub access wherever it is attached in Slack, with the Python SDK:

```python
client = anthropic.Anthropic()

result = client.beta.organization.claude_tag.bundles.repositories.retrieve(
    "capp_011CZkZjLP1cWxj5EtMmdgbq"
)
```

Both `repositories` (write access) and `read_only_repositories` (read-only access) come back with no entries. That result does not prove what she wants. The two lists are not a full audit of the Bundle's GitHub access. A Bundle with nothing in either list can still hold access that the lists leave out, a personal account's repositories being one example. Her handover note should report that the lists are empty, not that the Bundle reaches nothing. The Claude Tag API is in beta and limited to Claude Enterprise organizations.